The Claude API, Anthropic's first-party platform, lists citations with the status Available in the Messages API, and the listing covers all models. Citations ground a response in documents included in the request by returning the exact passages that support each claim. A request opts in on the `document` content block; in the Python SDK the field is `"citations": {"enabled": True}`.